Rewriting prompts is not a required step in adopting Claude Sonnet 5.5. System prompts and user prompts that served Claude Sonnet 5 can be expected to perform well as they stand, and new ones can begin from the patterns used for that earlier model. A developer whose workload consists of the most demanding long-horizon tasks faces a different decision, though. For that class of work, Claude Sonnet 5.5 is not the preferred option, and an Opus model is the one to select.